# Handover notes for the incoming owner of a Claude Console organization

You are inheriting our Claude Console organization and the automation around it. Four points deserve attention in your first week.

**Why we hold a Developer API key at all.** Claude Platform treats this kind of key as the option of last resort. It comes after signing in with the CLI, which serves a developer's own machine, and after Workload Identity Federation, which serves CI and servers with an identity provider. Our one key exists because a reporting tool needs a key, so neither other method works there.

**The old invitation script.** It used an API key to invite members. On January 7, 2027, sensitive actions were blocked for API keys by default in Claude Console organizations, and inviting members was one of those actions. Do not assume that the script still works.

**Managing admins.** That same day, the Admin API was extended so that it could manage admins. The extension reached most Claude Console organizations, so confirm that ours is among them before planning around it.

**Plugin version questions.** A colleague may report pushing a change to Git while still having the older plugin. A January 7, 2027 change allowed Git-synced updates to member-owned plugins to wait for their content scan, leaving the member on the existing version until then.

**Gaps in the preferences export.** Our export reads the Compliance API's user preferences endpoint, which is in beta. On January 5, 2027, that endpoint started withholding some members' saved instructions.